Sofia is a consultant who builds admin tooling for three clients, and she wants to reuse one script that removes unwanted Claude add-ons. The first client is on Claude Enterprise. The second is a startup with a Claude Console organization. The third is on Claude Enterprise with HIPAA readiness enabled.

Her script calls the Delete Plugin endpoint, `DELETE /v1/organizations/plugins/{plugin_id}`, which is part of the Plugins API. That API is available to Claude Enterprise organizations only. It is not available to Claude Platform (Claude Console) organizations, which rules out the startup, and it is not available to organizations with HIPAA readiness enabled, which rules out the third client. Only the first client qualifies. There, Sofia needs an Admin API key with the `write:plugins` scope, and the endpoint will permanently delete Plugins that are in a `manual` marketplace.